**Turning fast mode on or off in a Claude Code cloud session**

Fast mode can be switched on or off from inside a Claude Code session that runs in the cloud, and the switch applies to that session. It works only for accounts on which fast mode is available. It also depends on the Claude Code version installed in the session's environment, which must be v2.1.271 or newer. With both requirements met, the command to enter is `/fast`.